**Automating a storage move across workspaces**

An organization that manages workspaces through code can move them from one Amazon S3 bucket to another without clicking through the Claude Console. The new bucket must be registered and then activated before any workspace points at it. After that, each workspace on the old bucket gets an attach request with the new bucket's ID. These are Admin API operations for Enterprise Frontier Safeguards, which is in beta; Claude Platform on AWS customers consult their Anthropic account team first.